Submit, wait, read: a batch job against the Claude Message Batches API passes through these three stages, and the Anthropic C# SDK has one method on `client.Messages.Batches` for each. Sending the requests comes first, through `Create`. The waiting stage looks at the status again and again until processing is over, using `Retrieve`. Collecting the per-request results comes last and belongs to `ResultsStreaming`.

```csharp
var batch = await client.Messages.Batches.Create(batchParams);   // submit (a BatchCreateParams)
batch = await client.Messages.Batches.Retrieve(batch.ID);        // check; repeat until "ended"
await foreach (var item in client.Messages.Batches.ResultsStreaming(batch.ID)) { } // read
```